**Keeping /on-brand in step with changing guidelines**

As a brand evolves, its Claude Cowork skill should follow without anyone filing a ticket. Claude can re-read the guidelines folder and the Figma library every Monday at 9:00 AM, draft an update to the /on-brand skill, and hand you a short changelog of what the update enforces differently. A folder stored on your computer is reachable only while the machine is on and awake with the Claude desktop app open. This weekly routine is a scheduled task, created by asking Claude or through Scheduled in the sidebar.